A library user passed an instance of his own class to a ported TOML writer and watched it get expanded as if it were a table. The run1-toml difference report in Anthropic's code-migration-kit-with-claude-code repository found this flaw in Translation A, the rulebook-guided TypeScript port of toml 0.10.2's encoder. Its `isTable` check followed the inventory's exclusion list, so any class missing from that list was misclassified.

Amendment 6 proposed replacing the exclusion-list phrasing with a positive definition, which the report called the faithful image of Python's `isinstance(x, dict)`:

```ts
Object.getPrototypeOf(v) === Object.prototype || proto === null
```

Class instances then count as leaf values, as they do in Python. The amendment also proposed assigning `isTable` a home module, since its semantics had been specified but its location had not.